Loomi Connect, a plugin in the Claude marketplace for Bloomreach Marketing and Search, has customer data tools that share the prefix `get_customer_`. They include the following five:

```
get_customer_prediction_score
get_customer_properties
get_customer_property_schema
get_customer_recommendations
get_customer_schema
```

Customers are among the Bloomreach Marketing and analytics objects that the plugin's read access covers, within the signed-in user's existing permissions.